**Claude asks for a program the shell doesn't have**

A `tool_use` block from the Claude API bash tool (`bash_20250124`) names `nonexistentcommand`, and the application's bash session has no such command. The conversation continues with a reply in the `user` role that quotes what bash printed, references the ID of the original call, and flags the outcome as a failure. The resulting structure is an error `tool_result`:

```json
{"role": "user", "content": [{"type": "tool_result", "tool_use_id": "toolu_01A09q90qw90lq917835lq9", "content": "bash: nonexistentcommand: command not found", "is_error": true}]}
```